**A cut-off paragraph and an edited request**

A chat interface shows a paragraph that ended mid-sentence when Claude refused, and the developer also wants to adjust the request before trying another model. The paragraph should come off the screen, because the second model has no view of that incomplete block, whether it takes over or restarts. Edits other than `resumption` follow an existing allowance: whatever a fallback credit retry may change or remove can differ here too. Both points apply to refusal retries with the Claude API's Resumable Messages beta.